The "Tell Claude what to change" box adds specific information to Claude's memory. In the new memory experience, reach it by going to Settings > Your Claude and selecting "Open" next to Claude's memory, or by going to Settings > Memory in the older Settings layout. Asking Claude directly in chat is a second way to add the same information.